**Vault calls that need no vault ID**

At the start of a Claude Managed Agents (beta) project, a developer may have no vault ID yet. Two requests work without one. Making a new vault, a place for credentials managed by Anthropic, is a `POST` request, and the operation is called CreateVault. Getting the list of vaults is a `GET` request, known as ListVaults. The URL path is identical for both: `/v1/vaults`.

```
GET  /v1/vaults
POST /v1/vaults
```